**Where `2026-10-21` and `managed-agents-2026-04-01` go when creating a memory on Amazon Bedrock**

The values `2026-10-21` and `managed-agents-2026-04-01` appear in the example request for Create a Memory, the beta Claude API endpoint on Amazon Bedrock that adds a text document to a memory store. Each one is sent in a header that the endpoint treats as optional. The date string belongs to `anthropic-version`, and `managed-agents-2026-04-01` belongs to `anthropic-beta`, whose type is an array of AnthropicBeta.

```
anthropic-version: 2026-10-21
anthropic-beta: managed-agents-2026-04-01
```